Reviewing a run of a museum's catalog-cleanup agent takes a developer most of an afternoon. She scrolls through dozens of tool calls to piece together which records were checked and why certain duplicates were left alone, because the agent's closing message says little more than that the job is finished.

A simple debugging technique for Claude Managed Agents (beta) helps here: add logging instructions to the agent's system prompt so that the agent summarizes what it did and what it found. For this agent, the addition might read:

```text
After each batch, summarize which records you checked, what you changed, and which duplicates you found but left unmerged.
```

The summaries are message text, which the transcript in the Claude Console's session viewer displays. They complement two other checks: `session.error` events, through which the session reports errors, and tool results.